**Q: I keep seeing two similar type names about human review in the Claude platform's beta Workspaces API. What does each one represent, and what goes inside?**

The two types are `BetaAnthropicHumanReview` and `BetaAnthropicHumanReviewParam`. The first is the Workspace's human review setting. The second, with the `Param` suffix, sets whether Anthropic's human review applies to the Workspace's inference data.

They share one shape: each is an object with a `type` whose value is `"disabled"` or `"enabled"`. The setting is therefore expressed as an object holding a string, like one of these:

```json
{ "type": "enabled" }
```

```json
{ "type": "disabled" }
```